A junior analyst uploads a retailer's monthly results and nothing else. There is no budget in the file, no note on what the business cares about and no loan terms. He expects Claude to fill the gaps.

The portfolio-monitoring skill in Anthropic's anthropics/financial-services repository tells Claude to ask in each of these cases. If the budget or plan is not provided, Claude is always to ask for it, as it is what results are compared against. Claude is not to assume sector-specific key performance indicators (KPIs), and should ask what matters for this company. If covenant levels are not known, Claude is to ask the user for the credit agreement terms.

The analyst can prepare by gathering the retailer's budget, a list of the measures that matter for it and the credit agreement terms.